Hours after an orchestra's developer repaired the OAuth metadata for its sheet-music lending tool, musicians still see the old sign-in behavior. The MCP server's document now has the right `resource` value, but the authorization server's document has been unreachable all afternoon.

The tool connects through an MCP tunnel in Claude Enterprise and uses split metadata. With split metadata or a Tunnel OAuth configuration, Claude saves the metadata of the MCP server and the authorization server together. When either read fails, Claude can go on using the saved copy for up to 24 hours. A correction to either document, including the `resource` fix, has to wait, and the saved copy can't be cleared.

The shorter cycle applies only when both reads succeed: then a sign-in rereads both documents if the copy is more than 5 minutes old.